Lena, a finance analyst at an education startup, totals token usage from OpenTelemetry traces with a query that adds up every attribute ending in `input_tokens`. Her monthly figure looks too high. The app measures each prompt with `POST /v1/messages/count_tokens` before sending it to Claude.

Her query is catching `anthropic.message.count_tokens.input_tokens`. This `int` attribute on the `anthropic.messages.count_tokens` span is the token count in the response. That count isn't usage, and it must not be included when summing token usage, so Lena should exclude it from the total.

The attribute still shows how large the measured prompts were. It appears only on the span that the Anthropic SDK emits, as does `gen_ai.request.model`, the request's model. The Claude API emits its own `anthropic.messages.count_tokens` span, but that span has neither attribute, so a prompt-size report has to read the SDK spans.